`AnthropicError` is what the Anthropic TypeScript SDK throws when a non-streaming Messages request has `max_tokens` above 21,333 and no `timeout` is set. The SDK estimates the duration from `max_tokens`, finds that it could exceed 10 minutes, and never sends the request. Three changes avoid the error: stream the response (recommended), reduce `max_tokens` to 21,333 or less, or set a `timeout`, but only if neither of the others is possible.

```typescript
// Throws AnthropicError: not streamed, no timeout set
await client.messages.create({
  max_tokens: 30000,
  messages: [{ role: "user", content: "Hello, Claude" }],
  model: "claude-opus-5-6"
});
```